**Telemetry attribution with the Enterprise Admin Console**

Telemetry attribution in Claude Desktop is automatic when the app is managed through the Enterprise Admin Console. Crash reports, part of essential telemetry, are attributed to the organization. Product analytics, the non-essential telemetry, are attributed to the organization too, and additionally to the Claude account of the user who is signed in. Both kinds of telemetry are on until an administrator turns them off on the **Telemetry & updates** page.